Over a year, a payments team kept appending rules to its project's `CLAUDE.md`, the markdown file of persistent instructions that Claude Code reads at the start of every session. It has reached 600 lines, and tech lead Amara notices Claude following the rules less reliably than before.

Length is a likely contributor. In Claude Code, files over 200 lines consume more context and may reduce adherence to the instructions. A second, harder boundary exists as well: Claude Code skips a `CLAUDE.md` over 4 MiB.

Amara's file is far below 4 MiB, so it loads, but it is well past 200 lines. She can trim content that isn't needed in every session, or move instructions into path-scoped rules, which load only when Claude works with matching files.